`generate-changelog`, a custom command in the anthropics/claude-agent-sdk-python repository, tells Claude both where a new release's changelog entry goes and what it is drawn from. Claude is to update CHANGELOG.md by adding a section for the new version at the top of the file, right after the `# Changelog` heading. For the content of that section, Claude is to review the recent commits and merged pull requests since the last release.